PII detection, semantic routing and token controls are the three policy examples that MuleSoft's Claude marketplace listing gives for its MCP (Model Context Protocol) server; PII means personally identifiable information. The listing says such policies can be applied and enforced across the full landscape, "for the infrastructure you already run." Of the MuleSoft MCP server's four key features, the one covering policy application and enforcement is Govern.